Two dates mark the status history of the Model Context Protocol (MCP) group that defines how agent skills are discovered, distributed and consumed through MCP. February 1, 2026 saw an Interest Group formed and an experimental repository created. April 16, 2026 brought the conversion from Interest Group to Working Group, producing the Skills Over MCP Working Group.